Projects in Claude Cowork keep related tasks together with their own files, links, instructions, and memory. On Team and Enterprise plans where Chat and Cowork are separate options, everyone who has Cowork can use projects, and there are no separate admin controls for them. Storage depends on the session type. For local sessions, where Claude's work runs on the user's computer, project data is stored on that computer. For sessions in the cloud, which run on Anthropic's infrastructure, projects are saved with the member's Claude account.